**Worked example: which sessions belong to the Engineering group?**

A manager wants a count of sessions for everyone in the Engineering group of a Claude Enterprise organization. The Compliance API answers this in three moves.

**1. Prepare the key.** The Compliance Access Key needs `read:compliance_org_data` to list or fetch groups and `read:compliance_user_data` to list a group's members. Create it with both.

**2. Collect member IDs.** Call `GET https://api.anthropic.com/v1/compliance/groups`, a path that takes no organization UUID, and find the record named Engineering. Its ID goes into the members call:

```bash
curl --fail-with-body -sS -G \
  "https://api.anthropic.com/v1/compliance/groups/rbac_group_01P9qRsTuVwXyZa2BcDeFgHjK/members" \
  -H "x-api-key: $ANTHROPIC_COMPLIANCE_ACCESS_KEY" \
  -H "anthropic-version: 2026-10-21"
```

One returned member has `user_id` `user_01WxYzAbCdEfGhJkMnPqRsTu` and `email` `priya@example.com`, along with `created_at` and `updated_at`. The report should show names, so it looks the ID up in the organization users list and finds Priya Sharma.

**3. Match sessions.** The field to compare depends on the kind of session:

| Session object | Field holding the person's ID |
| --- | --- |
| Local session | `user.id` |
| User-owned remote session | `user.id` |
| Agent-owned remote session | `started_by_user.id`, when one is recorded |

A join written only against `user.id` would miss the agent-owned remote sessions that Priya started. An agent-owned session with no recorded human ID has nothing to match against the member list, so the report puts it in a separate unattributed count.

The same `user_...` value can also be handed to the Activity Feed, the chat list and the remote session list, so step 2's output extends to those queries without any ID translation.